Hannah, a developer building an internal research assistant on the Claude Platform, learns that her company wants Anthropic to encrypt its Claude data with a company-owned key. She assumes that the switch is invisible and that everything will behave exactly as before.

She should check that assumption first. Customer-managed encryption keys (CMEK), available to eligible organizations on Enterprise plans and the Claude Platform, have limitations, and they disable or change some things in Claude. The place to look is the "Customer-managed encryption keys" page in the Claude API Docs. It lays out what is encrypted, what is disabled or changed, and the limitations. It also has setup guides for each cloud provider, so her colleagues can follow the one that fits their AWS KMS, Google Cloud KMS, or Azure Key Vault. Hannah can compare that page against what her assistant depends on before CMEK is enabled.